An RBS signature written to describe a message as a hash may mean something else after the upgrade to Claude API Ruby SDK v2 (API version `2026-10-21`): the alias for that hash form was redefined as the union of the user, assistant, and system classes. The redefined alias is now the right type for message values, since `Anthropic::MessageParam` exposes neither `role` nor `content` in RBS. Its name is `Anthropic::Models::message_param`, or `Anthropic::Models::Beta::beta_message_param` in beta.